An OAuth client secret sits two levels below `auth` in a Claude Managed Agents (beta) vault credential of type `mcp_oauth` (OAuth for an MCP server). In the Anthropic PHP SDK it is written together with the authentication type:

```php
'token_endpoint_auth' => [
    'type' => 'client_secret_post',
    'client_secret' => 'abc123...',
],
```

Its sibling keys give the token URL (`token_endpoint`, for Slack `https://slack.com/api/oauth.v2.access`), the `client_id`, the `scope` and the `refresh_token`. All five belong to one nested array within `auth`, named `refresh`.